A technical writer runs a version of Claude Desktop on third-party (3P) older than 20.10192.0. She merged an imported duplicate into her documentation project, but the folder with the imported files wasn't attached, because versions before 20.10192.0 don't add it during a merge. She doesn't need to copy files around by hand. She can add the folder herself:

1. Open the existing project's page.
2. Next to **Folder**, click **Add**.
3. If the menu shows **Choose a folder** in place of **Recent**, select **Choose a folder** first.
4. Select the duplicate's folder under **Recent**.

If the menu doesn't list the duplicate's folder, she selects **Choose a different folder**. The folder is in `~/Claude/Projects` by default and has the project's name, possibly with a number such as `(1)`.